**Q: What's the difference between `default_config` and `configs` on an `mcp_toolset`? I want everything off except what I approve.**

Both are optional fields of the toolset entry used by Claude's MCP connector (beta `mcp-client-2025-11-20`), which gives Claude the tools of a remote MCP server through the Messages API. `default_config` sets defaults for all of the server's tools. `configs` holds overrides for individual tools, keyed by tool name.

What you describe is allowlist mode. Set `default_config` to `{"enabled": false}` so that disabled is the default for every tool on the server:

```json
{
  "type": "mcp_toolset",
  "mcp_server_name": "example-mcp",
  "default_config": {"enabled": false}
}
```

Then add a `configs` field with an override under the name of each tool that you approve.